Marguerite, a retired teacher with a Claude Pro plan, is researching train routes and wants Claude beside the timetable pages instead of in a separate tab. The Claude in Chrome extension does this, letting Claude read, click, and navigate websites. She installs it in Google Chrome, since other Chromium-based browsers and mobile devices aren't supported:

1. Find Claude in Chrome in the Chrome Web Store.
2. Click "Add to Chrome."
3. Sign in with her Claude account when prompted.
4. Pin the extension by clicking the puzzle piece icon, then the thumbtack next to "Claude."
5. Grant the permissions that let Claude interact with the browser.

The Claude icon now appears in her Chrome toolbar. Clicking it opens a side panel that stays visible while she browses. Because Claude acts directly on websites, using it still carries risk.